**Lab: collecting the match values for a Compute Engine workload**

*Goal:* gather the three values that an Anthropic Workload Identity Federation (WIF) rule needs before a Compute Engine instance can exchange its Google identity token for a Claude API access token. The instance must have a user-managed service account attached, not the Compute Engine default one.

**Part 1: the stable ID.** Run:

```bash
gcloud iam service-accounts describe inference-worker@my-project.iam.gserviceaccount.com --format='value(uniqueId)'
```

Record the output in full, for example `104892101234567890123`. The complete number becomes `claims.sub`; a shortened form is not the value to enter.

**Part 2: the token's own claims.** On the instance, request a token from the metadata server and decode its payload:

```bash
curl -sS -H "Metadata-Flavor: Google" \
  "http://metadata.google.internal/computeMetadata/v1/instance/service-accounts/default/identity?audience=https://api.anthropic.com&format=full" \
 | jq -rR 'split(".")[1] | gsub("-";"+") | gsub("_";"/") | @base64d | fromjson'
```

Both query parameters matter. `format=full` makes the token include the `email` claim, and `audience` names the consumer that the token is issued for.

**Part 3: fill in the rule's `match` block.**

1. Enter the number from Part 1 as `claims.sub`.
2. Enter the decoded `email` as `claims.email`. With both claims set, a token passes only if the numeric ID and the readable address each agree with the rule.
3. Set `audience` to precisely the string used in the request, here `https://api.anthropic.com`. The rule then turns away tokens that Google issued for other consumers.

**Check your result.** Confirm that the decoded `iss` is `https://accounts.google.com`, that `aud` equals the rule's `audience`, and that `email` equals `claims.email`. If `email` is absent, request the token again with `format=full`; a missing `email` claim is the most common Google Cloud-side cause of a failed exchange.